Developers who want to talk with Claude, check its changes, and roll back an edit from VS Code have a product for that. The same product handles attaching files, choosing a different model, and keeping track of sessions, and it can connect MCP servers, plugins, and Chrome. All of this comes from the Claude Code extension for VS Code, and it becomes available once the extension is installed and you are signed in.